**`SDKAuth`, `Join` and the main loop**

`SDKAuth` and `Join` are two Zoom Windows SDK calls after which the app must process Windows messages while it waits, and the main application loop must process them continuously. The Windows message loop guide in the Zoom plugin for Claude sketches all three, with `ProcessMessages()` standing for the app's message handling:

```cpp
authService->SDKAuth(authContext);
while (!authenticated) {
    ProcessMessages();
}

meetingService->Join(joinParam);
while (meetingStatus != IN_MEETING) {
    ProcessMessages();
}

while (!exit) {
    ProcessMessages();
}
```